At 2 a.m. an on-call engineer for a ticketing service stares at an error dump from code he didn't write. The explanation may be somewhere in a sprawling internal wiki, but searching it takes time he doesn't have.

Anthropic's Security Engineering team used Claude Code in two ways that bear on this, according to "How Anthropic teams use Claude Code" (July 24, 2025). During incidents, they fed it stack traces, the records of calls leading to an error, along with documentation, to trace control flow through the codebase. Anthropic reported that problems typically taking 10-15 minutes of manual scanning resolved 3x as quickly.

The team also had Claude ingest multiple documentation sources and create markdown runbooks and troubleshooting guides. Those condensed documents became context for debugging real production issues, which Anthropic said was often more efficient than searching through full knowledge bases.